**Which results may shape a revised skill description**

Whoever rewrites an Agent Skill's `description`, a human author or a prompted LLM, should work only from failures in the train set of eval queries. The held-out validation set is still scored every round, because it shows whether changes generalize, but its results must not feed into the edits. Scoring both sets, finding the train failures and revising continue until every train query passes or gains are no longer meaningful. This cycle is the description optimization loop.